A developer working through Anthropic's "Ship Your First Managed Agent" workshop opens the project folders and finds a write-up of a shopping cart slowdown, complete with a date and a commit hash. She wonders whether it describes a real outage at some company.

It does not. The workshop, kept in the GitHub repository anthropics/cwc-workshops, is built around an on-call dashboard for a fictional e-commerce stack, and its `memory-seed/incidents` folder holds mock incident records for that stack. The file she found is `2026-02-11-INC-2101-cart-n-plus-one.md`, titled "INC-2101: cart p99 latency (2026-02-11)". It describes a made-up incident in which the cart's p99 latency (the response time that 99 percent of requests stay under) suffered because of an N+1 query, meaning one database query per request turned into one query per item.